**Claude Duet: what it is and what it rests on**

Claude Duet is Anthropic's proactive agent. It does work for a user on a cloud-based computer, or on the user's own computer if the user allows that, and it can use all the apps and services the user has chosen to connect to Claude. It runs continuously even after the app is closed, so it can read the inbox, draft replies, book things and run routines while the user is away.

Two layers of protection sit underneath it. One is safety training in the Claude model itself; the other is the set of safeguards that exist in products like Claude Code and Claude Managed Agents. On top of those, Anthropic added new protections for working across a user's accounts and acting on their behalf. The company traces its thinking to its 2025 framework for safe and trustworthy agents, which puts people in control and treats privacy and secure interactions as basic requirements.

Anthropic says three principles guide the agent's behavior:

1. The user's information, and what other people share in connected apps, is handled with discretion, using a new classifier that checks drafted messages before they go out.
2. The user stays in control of what the agent does on their behalf.
3. The agent is designed not to see passwords entered in its sign-in form, browser cookies, or sign-in tokens for connected apps.

The third principle relies on separation. Those credentials pass through separate machines that the model can't access, and Claude Duet can't save them to its memory. The approvals and safety checks that govern its actions run on those machines too. Claude Managed Agents, the infrastructure that businesses use to run agents in production, keeps credentials apart from the agent in the same way.